**Q: How does Thomson Reuters' CTO describe the role of AI next to the company's human experts?**

Joel Hron, CTO at Thomson Reuters, presents AI as a way of distributing what the company's experts know. In Anthropic's case study about the company's use of Claude, he said, "We combine real expert human knowledge with advanced technology." He explained that Thomson Reuters has experts across many different domains who generate content and workflows, and he added that for Thomson Reuters "AI is a tool to facilitate the distribution of that expertise through our software."